**Worked Example: Matching Recruiting Requests to Workable's Candidate Tools**

The Workable listing on the Claude marketplace says that the Workable MCP server turns natural language into real actions across recruiting and HR operations, for purposes such as sourcing talent, tracking approvals and pulling workforce insights. The server does this by giving an AI assistant named tools. This example follows an imagined recruiter through one session and pairs each request with the tool whose name fits it. The pairings are read from the tool names and are illustrative.

**Looking things up.** The recruiter begins with "Show me the candidates," which fits `get_candidates`. A request about one person fits `get_candidate`. A question about what has happened with that person points to `get_candidate_activities`, and a follow-up on a single item points to `get_candidate_activity`. For "What offer does this candidate have?" the matching name is `get_candidate_offer`.

**Recording an opinion.** After an interview, the recruiter wants feedback saved. Two tools fit: `add_review` for a review and `add_comment` for a comment.

**Deciding.** "Advance this candidate to the next stage" corresponds to `move_candidate`. For a person who will not continue, the recruiter could first ask for the reasons on file, which fits `get_disqualification_reasons`, and then give an instruction that fits `disqualify_candidate`.

**Adding people.** A new applicant matches `create_candidate`, while someone meant for a talent pool matches `create_talent_pool_candidate`.

The session touches twelve tools. Six of them retrieve candidate information and begin with `get_`. The other six create a candidate or act on one.